An integration engineer is writing one helper function to edit every kind of stored login that his company's Claude Tag Bundles hold for outside services. He assumes that sending one changed field always leaves the others alone. In the Claude API's beta Update Bundle Credential endpoint (`POST /v1/organizations/claude_tag/bundles/{bundle_id}/credentials/{credential_id}`), the `auth` object, which describes how the credential authenticates, follows two different rules.

For `bearer` and `basic`, the `auth` object replaces the whole object, so the helper sends it complete. For `gcp_service_account_key` and `oauth2_jwt_bearer`, a field left out is unchanged, although changing a setting still requires the secret (`key` or `private_key`). In every case the `type` in `auth` must match the credential's existing type, so an update cannot turn a `basic` credential into a `bearer` one.